**If I enable Share chats externally for our Claude Enterprise org and later disable it, I figure re-enabling it brings our contractors' access back. Correct?**

It won't. Share chats externally, an admin setting on Team and Enterprise plans, is off by default. While it's on, members can invite anyone outside the organization by email, and each invited person signs in with that address to see a view-only snapshot of the chat.

Switching it off removes outsiders' access to shared chats, and switching it on again doesn't restore what they lost. The setting is in Organization settings > Data and privacy, in the Sharing section. HIPAA-ready organizations and those using customer-managed encryption keys don't have it.